**Q: Which events get flagged for special monitoring in Anthropic's clinical trial protocol skill? We work on both drugs and devices.**

The skill calls them events of special interest and keeps two lists. For drugs and biologics:

- Infusion reactions (hypersensitivity, cytokine release syndrome)
- Immune-related adverse events for immunotherapy (pneumonitis, colitis, hepatitis, endocrinopathies, dermatitis, neuropathies)
- Organ-specific toxicities (cardiac, renal, hepatic, neurological)
- Hypersensitivity reactions such as anaphylaxis
- Tumor lysis syndrome, for oncology interventions

For devices, the list covers malfunctions (any failure to operate as intended), migration or displacement, fracture or breakage, device-related infections, the need for removal or revision, and device-related thrombosis or embolism.